Last month a property management firm archived an old environment, the place where Claude's sessions for a maintenance Slack channel were set to run. The developer expected the channel's configuration to reflect that, but reads still show the old `env_` ID.

This is how the Claude Tag API (beta, Claude Enterprise organizations only) behaves. It checks `environment_id` and `model` only at the moment they are written. Writing an archived environment returns `400`, but if the environment or the model changes afterward, responses keep returning the stored value. Seeing an ID in a response shows what was stored, not that it would pass the check today.

When the firm retires an environment or changes models, the developer should update the channels and workspaces that store the old value, or send `null` to make them inherit again:

```json
{"settings": {"environment_id": null}}
```